**A tool for a sales team that already works in Claude**

Priyanka runs sales operations at a freight brokerage. Her reps already use Claude, and her director has asked whether there is something they can attach to it that is built around people and software agents selling side by side.

One candidate is Nooks, which is listed as a plugin in the Claude marketplace at claude.com/marketplace/plugins/nooks. The listing describes Nooks as "the Revenue Agent Platform where human sellers and AI agents work together to drive pipeline and win more deals." That wording is the listing's own description of the product, and it matches what her director asked for: human sellers and AI agents working together.

To try it, Priyanka opens the Nooks listing and selects "Add to Claude", a link that opens in a new tab.